An in-house patent counsel is comparing one patent claim against three competing devices and worries the spreadsheet will turn into a tangle. In Anthropic's claude-for-legal repository, the litigation-legal plugin's /claim-chart skill handles this by writing one row per element, or one row per element × target when multiple targets are being compared. A target here is the thing the elements are mapped against, such as an accused product.

Next to each evidence column sits a hidden source column with the verbatim quote and its pin cite. Hovering over a cell reveals the quote, through cell comments in Excel or notes in Google Sheets. Each evidence column also has its own `Verified` column, blank by default, for the reviewer to fill in. This citation and verification pattern is borrowed from the corporate-legal plugin's `tabular-review` skill.